**Token or app: choosing the setup path for a code host in Claude Tag**

Pasting a service account's personal access token, and entering a hostname under **Advanced > Allowed websites** if the instance is self-managed, is how an admin sets up GitLab in Claude Tag. Those steps do not carry over to GitHub. There, a self-managed deployment uses the GitHub Enterprise setup, and authentication comes from a separately installed app, the Claude GitHub App.